Anthony manages the software budget for a state health office. Every month he wants his internal dashboard to show who on the team used Claude and roughly what it cost, and so far he has typed the numbers in by hand.

The Analytics API in Claude for Government fits this job. Release 2026.11.10.2 added it, in beta. It returns an organization's usage and estimated cost down to each member, with names and email addresses, so each dashboard row can be tied to a person.

The API is off until an owner or tenant administrator turns on **Analytics API** under Config > Admin Console, so Anthony's first step is to ask one of them. He should label the cost figures as estimates on the dashboard, since that is what the API returns.